A secret manager and a model gateway are two services in which separate self-hosted Claude Managed Agents deployments also have to be kept apart, if the deployments use them. In the secret manager, keep each deployment's secrets separate from the others'. For the model gateway, give each deployment its own value for a header such as `x-tenant-id`, configured under `inference.headers`, so that the deployments can be told apart.